**The Contact Center Web Preflight Runbook in the Zoom Plugin**

Anthropic's knowledge-work-plugins repository on GitHub includes a partner-built Zoom plugin, a Claude plugin for planning, building and debugging Zoom integrations. Among its files is the Contact Center Web 5-Minute Preflight Runbook, stored as `RUNBOOK.md` under `skills/contact-center/web/`. It is a checklist meant to be used before deep debugging of a Zoom Contact Center web integration.

The runbook states its own status. It is an operational convention that is recommended, and it is not a required skill file. The entrypoint of the skill is a different file, `SKILL.md`.

Eight numbered steps make up the checklist, in this order:

1. Confirm the integration surface.
2. Confirm the required credentials.
3. Confirm the lifecycle order.
4. Confirm event and state handling.
5. Confirm cleanup and upgrade posture.
6. Run quick probes.
7. Consult a fast decision tree for failures.
8. Consult the source checkpoints, which are pointers to documentation.

The first five steps ask the developer to confirm how the integration is set up, the probes test its behavior, and the decision tree maps three failure symptoms to causes.

A caution near the top of the runbook says that SDK and API names can drift by version, so current names should be validated against the docs or raw docs before release. The final step lists where to look. The official pages are https://developers.zoom.us/docs/contact-center/web/ and https://developers.zoom.us/docs/contact-center/web/sdk-reference/, and the raw docs in the repository are at `raw-docs/developers.zoom.us/docs/contact-center/web/`.